Builds that are slow but not broken, with the cloud provider returning capacity errors for a single instance type while other types work, call for communication rather than a bug fix, according to Anthropic's anthropics/oncall-kit. The situation is described as "overcast, not stormy", and switching to a fallback instance type is suggested only when policy names such a type. The kit's fictional runner-infra triage reference has a word for the provider running out of that machine type: a stockout.